Deleting the account of a person who attested on the Security posture page in claude.ai changes one stored detail. The attestation, which records how the organization stands on a security control, keeps its fields but without that person's account, and keeps its comment, the written answer saved with it. The Activity Feed is a separate matter: it can hold its own record of who attested, and deleting the account does not delete that record.